The `__main__` block of the Claude API's Python orchestration mode example chooses a task, builds the agent and prints its first answer:

```python
task = (
    sys.argv[1]
    if len(sys.argv) > 1
    else "Explore the current directory, then give a thorough review: what it does, "
    "code-quality issues, and concrete improvements."
)
agent = ModeAgent(MODEL)
print(agent.turn(task))
```

`ModeAgent` is the example's agent loop, and `MODEL` is `"claude-opus-5-6"`. Orchestration mode, which lets the model fan out to subagents by default, is on for this turn. Bash commands run with no sandbox.